**Timeline: one code_verifier through a Zoom OAuth sign-in**

This sequence traces the `code_verifier`, the random secret at the center of PKCE (Proof Key for Code Exchange), through the server-side flow in the PKCE guide of the Zoom plugin in Anthropic's knowledge-work-plugins repository.

**Creation.** The `/auth` handler calls the guide's helper `generatePKCE()`, which returns the verifier and its SHA256 hash, the `code_challenge`. The verifier goes into `req.session.pkce_verifier`.

**Authorization.** The user is redirected to Zoom. The verifier must stay out of this URL; the PKCE values in the request are `code_challenge` and `code_challenge_method=S256` only.

**Possible interception.** Zoom returns an authorization code after the user approves. If an attacker captures the code and tries to trade it for tokens, Zoom asks for the `code_verifier`. The attacker lacks the original, so the exchange fails.

**Callback.** The `/callback` handler needs the verifier from the first moment of the flow. A handler that calls `generatePKCE()` again gets a fresh verifier that will not match the original challenge, so it must read `req.session.pkce_verifier` instead.

**Token exchange.** This is the first and only request in which the verifier is sent to Zoom, in the body of a POST to `https://zoom.us/oauth/token`. The guide's server-side example attaches two headers: a form-encoded content type, and Basic authorization holding the base64 encoding of the client ID and client secret joined by a colon.

```javascript
headers: {
  'Authorization': `Basic ${Buffer.from(
    `${process.env.ZOOM_CLIENT_ID}:${process.env.ZOOM_CLIENT_SECRET}`
  ).toString('base64')}`,
  'Content-Type': 'application/x-www-form-urlencoded'
}
```

**Tokens.** Presenting the correct verifier, the legitimate app completes the exchange and receives its tokens.